A sales operations analyst set up alerts for one weekly demo call, yet his server now reacts to every Zoom meeting in the company. The cause is that Zoom webhooks are account-level: they deliver events for all meetings, and the receiving code must filter them.

The Zoom plugin's webhook example (anthropics/knowledge-work-plugins) marks this step as critical. `trackedMeetings` is a Set of meeting IDs, stored as strings, that the server has chosen to follow. The handler reads the ID from the payload and skips anything outside the set:

```javascript
const meetingId = String(payload.object.id);

// CRITICAL: Filter events - only process tracked meetings
if (!trackedMeetings.has(meetingId)) {
  console.log(`⏭️  Ignoring event for untracked meeting ${meetingId}`);
  return res.status(200).send();
}
```

An ignored event still gets an HTTP 200 response.